**`git -c core.hooksPath=/dev/null push` in a Claude Code watch**

This is the form in which Claude writes its git fetches, merges, commits and pushes during a watch when it acts without a message from you. A watch is Claude's ongoing pull request work after `/ship`'s review or `/steward`.

```text
git -c core.hooksPath=/dev/null push
```

Native Windows uses this form:

```text
git -c core.hooksPath=//./NUL push
```

Git hooks in the repository's hooks folder don't run for those commands. They do run for `/ship`'s own commit and push. Claude Code runs `/ship`'s commit, push and pull request commands itself, outside the sandbox.